Two conditions decide whether a connector, memory, custom tool or skill, or schedule enters the first version (v0) of a founder's agent: the core job must need it, and it must be wireable now. Otherwise it is planned as a numbered v1 or v2 increment. The baseline underneath is a single drafts-only agent in a cloud environment with the full toolset, started by an Outcome kickoff (`user.define_outcome`, max_iterations 3). Its model is Opus-class unless speed or cost matters more for the use case, in which case Sonnet is used. This is how Anthropic's launch-your-agent skill scopes Claude Managed Agents builds.